Searching his editor's autocomplete for something called `admin`, a C# developer at a hotel housekeeping software firm comes up empty. He is about to write raw HTTP calls for managing the firm's Claude organization.

The SDK already wraps the Admin API, under the word "organization". The spelling follows each language:

* `client.organization` in general, as in Python
* `client.Organization` in C# and Go
* `client.organization()` in Java and Rust
* `$client->organization` in PHP
* `ant organization` in the `ant` CLI

His entry point is therefore `client.Organization`. A simple first call is the organization info endpoint, which returns the organization's `id` and `name`. In Python, with an Admin API key in `ANTHROPIC_API_KEY` or an access token in `ANTHROPIC_AUTH_TOKEN`, it looks like this:

```python
client = anthropic.Anthropic()

organization = client.organization.retrieve()

print(f"id: {organization.id}")
print(f"name: {organization.name}")
```